**`user`, `read_only`, `cap_drop` and `security_opt` in the tunnel compose file**

These four keys appear on `setup`, `cloudflared` and `mcp-proxy`, the tunnel stack services in the reference `docker-compose.yaml` for MCP tunnels on Claude Platform (research preview, programmatic access):

```yaml
user: "65532:65532"
read_only: true
security_opt:
  - no-new-privileges:true
cap_drop:
  - ALL
```

In order, they select a non-root user, make the filesystem read-only, disable privilege escalation and drop all Linux capabilities. Each of the three images is also pinned by SHA-256 digest.